The delegation diligence loop, a testing method from Claude Academy's Claude 101 course, runs in a fixed order. First, pick a specific analytical task that you want to delegate to AI, and be precise about what you need from it. Second, locate past data on which you already completed that analysis. Third, work with the AI to reproduce the earlier work. Fourth, evaluate its results systematically. Finally, identify the gaps, refine your delegation and run the test again.